Workspaces, API keys, Claude Console settings, and any zero data retention (ZDR) arrangement belong to the Anthropic organization where they were set up, and none of them transfers to a new organization for Claude Models on Google Cloud (Anthropic managed). Recreate the workspaces there. Instead of creating API keys, grant IAM roles on the Google Cloud project. If the new organization needs ZDR, request it from your Anthropic account representative.